The IDC Quanta connector lets a user put a question to Claude in plain language and receive a result drawn from IDC's research library. According to its Claude marketplace listing, the result can take three forms: a sourced answer, a vendor scorecard or a competitive brief. The listing names four subjects that these can address, which are market sizing, vendor evaluation, competitive positioning and forecasts.